**Q: Claude had written half an answer before it refused. Can the fallback model pick up from there? I was going to paste `response.content` back in untouched.**

It can, but clean the content first. With fallback credit (Claude Platform beta, header `fallback-credit-2026-07-01`), you append an `assistant` message built from the refusal's content blocks to your original messages and send it with the refusal's credit token. Remove `tool_use` blocks, and if the final remaining block is text, strip its trailing whitespace. In the Python SDK:

```python
def continuation(content):
    blocks = [block for block in content if block.type != "tool_use"]
    if blocks and blocks[-1].type == "text":
        blocks[-1] = blocks[-1].model_copy(update={"text": blocks[-1].text.rstrip()})
    return {"role": "assistant", "content": blocks}

retry_messages = [*messages, continuation(response.content)]
```

Pass the token as `fallback_credit_token`. Skip this attempt when `stop_details.fallback_has_prefill_claim` is `false`.